`stop_reason: "pause_turn"` may come back several times within one Claude API turn that uses server-side tools, and each of those responses must be kept in the conversation, not just the newest. A later response can begin with the result of a tool call that an earlier paused response issued. If the response containing that call has been dropped from `messages`, the API answers with a 400 error.